**An installer wizard that asks which provider to use**

A domain-abuse monitoring product is installed by verified security organizations, and its setup wizard lets each one choose where Claude Mythos 5 is reached. The developer planned to store a single model name and reuse it whatever the choice.

That plan holds for four of the five platforms. Amazon Bedrock is the exception, because its ID carries an `anthropic.` prefix. The wizard needs this mapping:

| Choice in the wizard | Model ID |
| :-- | :-- |
| Amazon Bedrock | `anthropic.claude-mythos-5` |
| Claude API | `claude-mythos-5` |
| Microsoft Foundry | `claude-mythos-5` |
| Claude Models on Google Cloud (Google managed) | `claude-mythos-5` |
| Claude Models on Google Cloud (Anthropic managed) | `claude-mythos-5` |

One branch for Bedrock and a shared default for the rest covers every case. Claude Mythos 5 itself remains limited to organizations verified through Anthropic's verification programs.